**"Setup token" on Docker Compose: command, output, and retry**

"Setup token" is the certificate option in which a Claude Enterprise MCP tunnel's setup component writes a CA and the proxy's server certificate to `data/`. It adds the CA with an Owner's token through the tunnel certificate API, which is in beta. Run it from the deployment directory:

```bash
(
  printf 'Setup token: '; read -rs API_TOKEN; echo
  export API_TOKEN
  docker compose run --rm -T -e API_TOKEN setup </dev/null
)
```

Success ends the log with `init completed successfully`. On failure, keep `data/`, correct the error, and rerun. Setup keeps a CA that it finds there.